Owen tagged older releases of his plugin so that colleagues on an earlier Claude Code could still install one, but none was offered. His `plugin.json` names the plugin `deploy-helper`, while his marketplace file lists it as `deploy-tools`.

The mismatch is the problem. Claude Code v2.1.323 or later can install an earlier compatible release when the user's version is outside the newest release's `engines` range, and it looks up tags by the marketplace entry's name. The entry therefore needs the same `name` as `plugin.json`. In `.claude-plugin/marketplace.json`, matching names look like this:

```json
{
  "name": "your-marketplace",
  "owner": { "name": "Your Name" },
  "plugins": [
    { "name": "deploy-helper", "source": "./" }
  ]
}
```

The rule applies to `github`, `url`, `git-subdir`, and relative-path sources.